**Wrong model versus edited history: same failure for thinking blocks?**

Different outcomes. On Claude models with preserved thinking, a model mismatch is the gentle case. If the model you switch to can't use a thinking block, as with Claude Opus 5.5 and blocks from Claude Fable 5.1, the API drops that block for the one request, and the block never triggers an error. A prefix mismatch is stricter. The prefix check requires `system`, `tools` and every earlier message ahead of a block to be unchanged, and a request with a block that fails it can get a 400 error. `prefix_mismatch_behavior` chooses between that error and having the API drop the failing blocks.